**Choosing between the `ant` CLI worker and the SDK worker**

A self-hosted Claude Managed Agents environment needs a worker, the process on your infrastructure that claims work items and executes tool calls. Two questions decide which worker to run.

*Does the agent need custom tools?* If not, the `ant` CLI is enough:

```sh
export ANTHROPIC_ENVIRONMENT_KEY=sk-ant-oat01-...
ant beta:worker poll --environment-id env_... --workdir /workspace
```

This worker offers `bash`, `read`, `write`, `edit`, `glob` and `grep`, and the list cannot be changed. Anything beyond those six tools means moving to the SDK worker path. There `EnvironmentWorker` also starts with the built-in tools, but you can add to or replace them by building `AgentToolContext(workdir=, client=, session_id=)`, calling `beta_agent_toolset(env)` in Python or `betaAgentToolset(env)` in TypeScript, and passing the tools to the lower-level `tool_runner()`. If you plan to set `auto` or `always_ask` on a custom tool, upgrade the SDK serving that tool first.

*Do sessions attach memory stores?* A memory store's contents are kept by Anthropic, copied into the sandbox for the session and synced back when changed. The CLI worker does none of this mounting. The session still runs, but `/mnt/memory/<store-name>/` has nothing for the agent and no changes return. The SDK worker handles stores, provided the host is Linux or macOS with a writable `/mnt/memory`. Windows is ruled out because the worker uses `O_NOFOLLOW` when opening memory files.

*Both the CLI poller and memory?* Combine them. Leave `ant beta:worker poll --on-work` on the host to claim work, and inside each per-session sandbox run `EnvironmentWorker.handle_item()`, which services one already-claimed item.